A root-level `.claude/skills` folder turns a GitHub repository into a skill store for Claude Managed Agents (beta). Skills, which are reusable filesystem-based instructions that give an agent domain expertise, can sit there with the rest of the code base. When a cloud-sandbox session mounts the repository, they become available without being uploaded to the workspace and without an entry in the agent's `skills` array (`Skills` in C# and Go). The platform loads them at session start with no review step, which is why only trusted repositories should be mounted.